**Running Layers API modes at the same time**

Immersive Mode in the Zoom Apps SDK Layers API allows only one immersive context at a time. Camera Mode, which overlays the user's own camera feed, has more room: the Zoom plugin's Layers API reference says it can run simultaneously with Presentation mode. Presentation mode is the `immersive` view combined with the `rectangle` cutout, giving a canvas with full-width participant video tiles.